The hardest long-horizon work in Claude Managed Agents points to Claude Fable 5.2, written `claude-fable-5-2` in the agent config. A developer drafting a config for any other job can take the recommended default, which is `claude-opus-5-6`. The model is chosen as part of the agent config, next to the agent's system prompt, tools and skills.